**Blueprint/C++ Guardrails: checking that a node or function exists**

The Blueprint/C++ Guardrails are three checks in the Unreal join/start pattern of the partner-built Zoom plugin's Meeting SDK skill, found in anthropics/knowledge-work-plugins. The first reads: "Confirm node/function exists in selected wrapper mode." The wrapper is the layer through which an Unreal project reaches the Zoom Meeting SDK. Under this guardrail, a developer verifies that the node or function they plan to use is present in the wrapper mode they have selected.